Microsoft Foundry has two hosting options for Claude, and each supports a different set of web fetch tool versions. Hosted on Anthropic, a deployment can use all of them: `web_fetch_20250910`, `web_fetch_20260209`, `web_fetch_20260309` and `web_fetch_20260318`. Hosted on Azure, it can use `web_fetch_20250910` alone. Since dynamic filtering, cache bypass and response inclusion come only with the later versions, using them on Foundry calls for Anthropic hosting.